Adding an unknown parameter, giving a known parameter an odd value and dropping a required parameter are separate tasks, and the Anthropic Java SDK for the Claude API has a separate tool for each.

| Goal | Tool | Limit |
|---|---|---|
| Add an undocumented parameter | `putAdditionalHeader()`, `putAdditionalQueryParam()`, `putAdditionalBodyProperty()` | Trusted input data only, for security reasons |
| Set an undocumented or unsupported value on a documented JSON body parameter | A `JsonValue` passed to its builder method | Not for `model`, `maxTokens` or non-null `thinking` on Messages requests |
| Omit a required body parameter | `JsonMissing.of()` passed to its builder method | Works for only some required parameters |